Cache diagnostics, the Claude Messages API feature that compares a request with an earlier one to explain prompt cache misses, has a same-workspace requirement. The request identified by `previous_message_id` must have run in the same organization and the same workspace as the current request. If it ran elsewhere, the response's `cache_miss_reason` has the type `previous_message_not_found`, and no comparison is produced.